**The `"interval"` image pruning strategy**

`"interval"` is the default screenshot pruning strategy of the computer-use-best-practices quickstart in Anthropic's claude-quickstarts repository, implemented in `computer_use/formatters.py`.

```python
cfg.image_prune_strategy = "interval"
```

It lets the number of kept images step from `cfg.image_prune_min` up to `cfg.image_prune_min + cfg.image_prune_interval - 1` and then drop back. For `cfg.image_prune_interval` consecutive turns the same old images map to the same placeholder text. The request prefix stays identical over that stretch, so the prompt cache keeps hitting, and one cache write is paid every `cfg.image_prune_interval` turns instead of every turn.